**Q: Can I ask the Compliance API's settings endpoint what our retention setting was last month and who changed it?**

Not with that endpoint. The effective organization settings response (`GET /v1/compliance/organizations/{org_uuid}/settings`) shows the state at the moment you read it, and no snapshots are kept. It answers what is in force right now.

For history, turn to the Compliance API's Activity Feed. Changes to most of these settings show up there as events, which lets you audit who changed what and when. "Most" is not "all", so some settings may have no change events in the feed.